A misconfigured outbound firewall kept a spreadsheet-assistant's servers from reaching `auth.claude.com` for a while. The developer wonders whether every customer whose renewal failed in that window has to link again. These customers use Linked billing, which is part of the Claude Platform OAuth beta.

They don't, provided that the first request never connected. Anthropic's Python refresh sample marks a customer's stored tokens as on hold before sending, then sorts transport errors into two groups:

```python
try:
    response = httpx2.post(TOKEN_URL, json=request, timeout=REQUEST_TIMEOUT)
except (httpx2.ConnectError, httpx2.ConnectTimeout):
    save_tokens(connection_id, tokens)  # original record: removes the hold
    raise
except httpx2.TransportError:
    lost = True
```

Here `TOKEN_URL` is `https://auth.claude.com/v1/oauth/token`, `REQUEST_TIMEOUT` is `httpx2.Timeout(10, connect=2)`, and `save_tokens()` writes to your secret store. `ConnectError` and `ConnectTimeout` on the first request mean that the refresh token never left the process, so it can be sent later. Any other `httpx2.TransportError` counts as a lost refresh that might have taken effect, and the hold stays.